**Automated grading for Claude evaluations**

Automated grading is the scoring of evaluation test cases without a person judging each one. When building evaluations for Claude, it is the preferred approach if it allows a larger volume of test cases: many cases graded automatically are better than fewer cases with high-quality human grading. This guidance appears as a reference answer, the expected correct response to a test question, in the evaluation set of the Claude Cookbook retrieval augmented generation guide published on July 2, 2024.